**Our sales team keeps talking about deal stages, and I've been asked to fetch them from HubSpot and maybe set up a new pipeline. Where do I start?**

Start with the HubSpot Pipelines API. The HubSpot plugin's API reference in anthropics/claude-tag-plugins documents one call that returns all pipelines together with their stages, where `{type}` is either `deals` or `tickets`:

```
GET /crm/v3/pipelines/{type}
```

For your sales team's stages, `{type}` is `deals`. To create a pipeline, send `POST /crm/v3/pipelines/{type}` with this body:

```
{label, displayOrder, stages}
```

The stages of a particular pipeline live under `/crm/v3/pipelines/{type}/{id}/stages`, which accepts `GET` and `POST`.